Enterprise Frontier Safeguards (EFS) for customer traffic (beta) has a path with no customer eligibility check on Claude Platform. It applies when the offering is non-promptable, meaning the answer is no to whether end users can send open-ended prompts and get open-ended output, and the company holds the key and bucket. The company uses one user profile, an API record that identifies an application's requests, for its whole application. On a cloud platform, including Claude Platform on AWS, it asks its account team first.